Dolly's next focus, CTO Owen Morgan said in Anthropic's Dolly case study, was personalized learning at scale. The Dolly team envisioned Claude in Amazon Bedrock helping generate fully personalized assignments based on each student's ability, prior knowledge and engagement patterns. It was also developing support for inquiry-based learning, in which AI would scaffold open-ended questions and practical tasks aligned with proven educational frameworks. These were plans and work in progress at the time.